Tomás facilitates a Model Context Protocol (MCP) group and keeps agendas in a private shared document, then emails his notes to attendees a week later. People who missed the call complain that they cannot find out what happened.

SEP-2149, the MCP Group Governance and Charter Template (Final, created 2025-01-15), gives these materials a public home. Agendas must be published and publicly available. The agenda itself, or a link to it, should be posted as a GitHub Discussion in the Meeting Notes category of the modelcontextprotocol repository. After the meeting, the notes must go into that same discussion within 48 hours. Tomás can therefore make his document public, open one discussion per meeting that links to it, and add notes there within two days. SEP-2149 reflects the process as accepted; subsequent changes are not captured in it.